Prompt caching may or may not work when Claude Code's requests travel through an intermediary, because the outcome rests on that intermediary's behavior. The cache itself ends up at the destination to which the traffic is forwarded. This situation applies to anyone who routes Claude Code through an LLM gateway or sets a custom `ANTHROPIC_BASE_URL`.